To try things quickly, the maintainer of a grant-writing tool pastes her app's credentials after a `?` at the end of the token URL. The request is rejected, and she wonders whether to move them into a header or switch away from JSON.

Claude Platform OAuth, currently in beta and open to change, reads credentials from the request body. `auth.claude.com` rejects credentials in a URL query string, which explains the failure. An HTTP Basic `Authorization` header is no fix: `auth.claude.com` doesn't read credentials from it, and the pushed authorization request (PAR) endpoint can refuse a request that has one, so she shouldn't send it.

The body format is her choice. The PAR, token, and revocation endpoints accept JSON or form encoding (`application/x-www-form-urlencoded`), provided the `Content-Type` header matches the format she uses.